**Worked example: the cost of two questions with cached documents in the Claude API**

A Python support app sends a returns policy and a warranty as document blocks, then a question. Prompt caching applies to documents as well as text: one `cache_control` marker on the last document caches both.

```python
content = [
    {"type": "document",
     "source": {"type": "text", "media_type": "text/plain",
                "data": POLICY}},
    {"type": "document",
     "source": {"type": "text", "media_type": "text/plain",
                "data": WARRANTY},
     "cache_control": {"type": "ephemeral"}},
    {"type": "text", "text": "Can I return opened headphones?"},
]
```

Suppose the prefix, meaning everything through the marked warranty, is 5,000 tokens. Costs below are in units, where one unit is the normal input price of one token, and they cover only the prefix.

**First question.** Nothing is cached yet, so the API processes the whole prompt and writes the prefix as Claude starts replying. A write costs 25% more than normal input, so it comes to 5,000 × 1.25 = 6,250 units.

**Second question.** It arrives two minutes later with an identical prefix. Claude had already started replying to the first request, so the prefix is available to read. The read price differs by model:

| Model | Read rate | Read cost | Both questions |
|---|---|---|---|
| Most models | 10% | 500 | 6,750 |
| Claude Opus 5.5, Claude Sonnet 5.5 | 5% | 250 | 6,500 |
| Claude Fable 5.2, Claude Fable 5.1 | 2.5% | 125 | 6,375 |

Without caching, the two requests would cost 10,000 units for the same text, so a single read already saves money in every row. Had the second question never come, the app would have paid 6,250 units instead of 5,000.